Staff at a museum keep a spreadsheet noting whether the overnight agent that drafts exhibit captions started or not. Someone fills it in by hand each morning, and the extra runs that curators launch during the day usually go unrecorded.

Claude Managed Agents (beta) keeps this log already. The overnight job is a scheduled deployment, an agent on a cron schedule, and every trigger attempt writes a `deployment_run` record, whether the trigger was scheduled or manual. Record IDs begin with `drun_`. A record holds one of two things: the `session_id` of the session that the attempt created, or an `error.type` naming the failure.

The developer can build the morning view from `GET /v1/deployment_runs?deployment_id=...`, which is paginated and needs `anthropic-beta: managed-agents-2026-04-01`. The SDK method is `client.beta.deployment_runs.list` in Python and `client.beta.deploymentRuns.list` in TypeScript.